Circulating during a lab, a new middle school teacher is unsure what he should be noticing, and his discussion questions rarely go beyond asking what people think. The Lesson sequence section of a science plan from Anthropic's `k12-lesson-plan-creation` skill gives him specifics for both moments. It lays out the phases for the lesson's grade band.

Every investigation phase has 3 or more look-fors. Each look-for names the specific student behavior, why it matters for the three-dimensional standard, and what the teacher should do. The three dimensions are the Science and Engineering Practice, the Disciplinary Core Idea and the Crosscutting Concept.

Every discussion phase has specific science-based prompts rather than generic ones. A grades 3–5 example in the skill is "What pattern do you notice in your data? What does that tell us about cause and effect here?"